Marketing, development, design, and IT services are among the fields in which a Claude user can search for outside help through one marketplace listing. The listing says that it supports finding the right agencies and consultants, comparing them, and hiring one, with further fields covered beyond those four. The company making this claim is Clutch.co, in its entry in the Claude marketplace.